Claude 3 Sonnet's rollout as the default model for Cody Free users was followed by an approximately 75 percent increase in code insert rate, as Sourcegraph saw it and Anthropic's case study reported. Cody is Sourcegraph's AI coding assistant. Its users took almost twice as much code from Cody's suggestions and inserted it directly into their files, which the case study said indicated an increase in code quality.